To avoid reporting the pieces of one split purchase as duplicates, a duplicate check has to work on whole transactions instead of individual export rows. Claude is therefore instructed to collect rows under the ledger's transaction id first and to make comparisons only between transactions with different IDs. In QuickBooks that id is `TxnID`. The instruction belongs to month-end-prep, the month-end close skill in Anthropic's small-business plugin.